**Production is broken and I need a fix out fast. Since `/feature-dev` includes a code review step, it's the safest way to ship a hotfix, right?**

No. The README of the Feature Development Plugin (feature-dev), from Anthropic's `claude-plugins-official` repository, lists urgent hotfixes among the things not to use the plugin for. Its "Don't use for" list has four items: single-line bug fixes, trivial changes, well-defined simple tasks, and urgent hotfixes.

The review step is real, but it is Phase 6 of seven. Before reaching it, the `/feature-dev` workflow goes through discovery, codebase exploration, clarifying questions, architecture design, and an implementation phase that waits for your explicit approval. The README aims that process at larger work, such as new features that touch multiple files or need architectural decisions.